Seating policies at a theatre box office stay put for months, while the production notes that its chatbot retrieves turn over with each new show. Every refresh of the notes currently makes the policies get reprocessed too.

Prompt caching in the Claude Messages API can hold the two apart. Pass `system` as a list of text blocks and give each its own breakpoint, a `cache_control` marker that ends a cached segment. With the Python SDK:

```python
client = anthropic.Anthropic()

response = client.messages.create(
    model="claude-opus-5-6",
    max_tokens=1024,
    system=[
        {"type": "text", "text": instructions, "cache_control": {"type": "ephemeral"}},
        {"type": "text", "text": documents, "cache_control": {"type": "ephemeral"}},
    ],
    messages=[{"role": "user", "content": "Which shows have a matinee?"}],
)
```

The static instructions go first because they rarely change, and a change invalidates only its own segment and later ones. Updating `documents` therefore leaves the instructions cache, and any tools cache, intact. On models with preserved thinking, editing earlier content mid-conversation can return a 400 error when thinking blocks are sent back, so send those updates in a new message.